Right after upgrading the MCP Inspector (v2), Luca finds that his usual commands are refused, although everything worked an hour earlier with his connections still open.

A background daemon from the earlier release is still running. The mcpdo tool keeps connections in that daemon, `mcpdod`, and the fix depends on the error shown.

`daemon_version_mismatch` means the daemon comes from another Inspector release. He stops it normally:

```bash
mcpdo daemon stop
```

`daemon_unverified` means the daemon's release predates the `hello` challenge, in which each `mcpdo` command makes the daemon prove it holds the same token. Such a daemon fails the challenge, and `mcpdo daemon stop` cannot reach it either. He ends the process directly:

```bash
pkill mcpdod
```

On Windows, Task Manager does that job. A new daemon starts automatically the next time a command needs one.